A startup founder named Lindiwe is about to put her research chatbot on a public address and worries that strangers will run up her bill. She built on the Chat SDK × Claude Managed Agents quickstart, whose demo `getUser` function, the one that identifies the caller, trusts everyone.

For production, the quickstart says to replace `getUser` with a real session lookup that returns `null` for anonymous requests. It is the only thing between the public internet and the API budget. Once real auth is wired in, `/api/chat` returns 401 when `getUser` returns `null` or throws; the shipped demo never returns 401.

Login alone does not limit spending. The quickstart advises gating spend even behind auth, either by checking the resolved user ID against an allowlist in `getUser` or by rate-limiting per thread in the message handler.